**`retention_elapsed` first, 404 later**

`retention_elapsed` signals partial expiry of a Compliance API local session transcript (Claude Enterprise): the earliest calls have aged past retention, so one `content_unavailable` placeholder with this reason comes ahead of the messages still retained. After every call has aged out, the messages endpoint returns 404 Not Found. That status is shared with sessions that do not exist, sessions in organizations the key cannot read, and sessions under zero data retention. A malformed session ID is different and gets 400 Bad Request.